Anyone in the Model Context Protocol (MCP) community may attend a working group or interest group meeting, since closed sessions and organization-internal sessions are not allowed. How often a group meets, in what format and for how long is left to its Leads, with no set rhythm imposed. To let people find a call, each one has to be listed 7 or more days ahead at meet.modelcontextprotocol.io.